**`scan_unavailable` is judged by its spread**

`scan_unavailable`, when a scanned plugin reads that way in a Plugins API response (Claude Enterprise only), cannot be interpreted from one plugin alone. If all scanned plugins in the response show it, scan results might be unavailable. A security job then skips the `content_scan` tests for those plugins in that run and does not record a scan change. The plugin should be flagged when it shows the reading while others do not, or when the reading persists for several consecutive runs.